A regulatory digest that handles each agency speech as if it were an enforcement action is, by the account of Anthropic's `regulatory-legal` plugin, the result of a generic setup, along with a default watchlist and a default materiality threshold. Specific answers are said to produce digests that are quieter and more useful. The reason is that all of the plugin's digests, diffs and gap reports draw on one configuration, the file produced by the cold-start-interview skill (`/regulatory-legal:cold-start-interview`) in the `claude-for-legal` repository.